**I'm new to Claude Code and need to re-authorize Slack from a terminal because I'm using Remote Control. Do I just call the connector "Slack"?**

The name is a little longer than that. In Claude Code, a claude.ai connector's name begins with `claude.ai`, so the Slack connector is called `claude.ai Slack`. Put the whole name in quotes when you pass it to `claude mcp login` in a terminal on the machine running the session:

```bash
claude mcp login "claude.ai Slack" --no-browser
```

Inside a running session, `/mcp reconnect` takes the same name but without the quotes:

```text
/mcp reconnect claude.ai Slack
```